`AssertionError: ELEVENLABS_API_KEY is not set` and `AssertionError: ANTHROPIC_API_KEY is not set` are the API key errors listed in the ElevenLabs <> Claude cookbook, in Anthropic's claude-cookbooks repository. The fix begins with verifying that `.env.example` was copied to `.env`:

```bash
cp .env.example .env
```

Next, edit `.env` so that both keys are set correctly, check them for typos or extra spaces, and confirm that the ElevenLabs key has the required permissions.